**Live counter for thinking tokens in a Claude API stream?**

*Want to show users how much reasoning has happened so far. Possible?*

Yes, through a beta feature that streams an estimated token count. Send the `thinking-token-count-2026-05-13` beta header with your streaming request to the Claude API. The header adds a field named `estimated_tokens` to `thinking_delta` events, the events that a thinking block emits between opening and closing. You can build your counter from those values.

Availability depends on the model and on `display`, the setting that controls what thinking text you get back. Claude Opus 5.6 and Claude Sonnet 5.6 send estimates with every `display` value. Other models send them with every value apart from `"summarized"`.